Lift technicians pick up yesterday's conversation in a maintenance assistant and get a 400 error: "Tool reference 'read_fault_log' not found in available tools". Overnight, a deployment dropped that function from the configuration, while the saved chat still points to it.

With the tool search tool on the Claude API, a discovered tool is recorded as a `tool_reference`, which holds a tool name. The API expands references throughout the history using the definitions in the request's `tools` array, and a reference with no definition there produces this `invalid_request_error`. The fix is to give every tool that could be discovered a complete definition on each request:

```json
{
  "name": "read_fault_log",
  "description": "Read the fault log of a lift controller",
  "input_schema": {
    "type": "object"
  },
  "defer_loading": true
}
```

Because of `defer_loading: true`, the definition enters Claude's context only upon discovery.